In the Claude Security plugin for Claude Code, verification sets limits on what a finding may say about itself. Its confidence cannot exceed what its verification earned. Its severity is capped as well: once two of the verifiers who confirmed the finding have rated it, the finding cannot claim a higher severity than they support. Verifiers are the independent agents that try to disprove each candidate. The record of how thoroughly a run was verified is computed in code, not asserted by the model that produced the findings, so a reader can check it.